Zoom Canvas has a listing on the Claude marketplace at claude.com/marketplace/plugins/zoom-canvas, where it carries the tagline "Create, organize, and share files effortlessly." The listing describes what happens once Zoom Canvas is connected to Claude: users can create documents, find them, edit them and share them, and they can do all four without leaving their conversation with Claude.